Before Amara's sales-coaching app can grab a presenter's screen in Zoom, it has two jobs: find out who is presenting, and switch on access to the unprocessed frames. She holds a pointer to the meeting object and wants to know where each ability lives.

In the Zoom Meeting SDK for Windows, `IMeetingService` supplies one controller for each job, as the screen share capture example in the partner-built Zoom plugin (Anthropic's knowledge-work-plugins repository) shows. `GetMeetingShareController()` returns an `IMeetingShareController`, whose `GetViewableSharingUserList()` lists the users currently sharing. `GetMeetingRecordingController()` returns an `IMeetingRecordingController`, whose `StartRawRecording()` must be called first because raw data access requires it.

```cpp
IMeetingShareController* g_shareController =
    meetingService->GetMeetingShareController();
IMeetingRecordingController* g_recordController =
    meetingService->GetMeetingRecordingController();
```

The example checks that neither pointer is null before it continues, so Amara adds the same check.